**Getting a Windows C++ application into a Zoom meeting**

To enter a meeting from native C++ code, an application needs a meeting service object, a listener attached to it, and a set of join parameters. The Zoom plugin's zoom-meeting-sdk-windows skill (in anthropics/knowledge-work-plugins) arranges these in a fixed order for the Zoom Meeting SDK for Windows: include `<meeting_service_interface.h>`, create the `IMeetingService*`, attach the listener before joining, prepare a `JoinParam`, and join. Success is confirmed when the `SDKError` result is `SDKERR_SUCCESS`. The final step is `meetingService->Join(joinParam)`.

```cpp
CreateMeetingService(&meetingService);
if (!meetingService) return false;

meetingService->SetEvent(
    new MeetingServiceEventListener(&OnMeetingJoined, &OnMeetingEnds, &OnInMeeting)
);

JoinParam joinParam;
joinParam.userType = SDK_UT_WITHOUT_LOGIN;

SDKError err = meetingService->Join(joinParam);
```